**The `_SUPPORTED_CAPABILITIES` variables for pinned models in Claude Code**

`ANTHROPIC_DEFAULT_FABLE_MODEL_SUPPORTED_CAPABILITIES`, `ANTHROPIC_DEFAULT_OPUS_MODEL_SUPPORTED_CAPABILITIES`, `ANTHROPIC_DEFAULT_SONNET_MODEL_SUPPORTED_CAPABILITIES` and `ANTHROPIC_DEFAULT_HAIKU_MODEL_SUPPORTED_CAPABILITIES` each describe one pinned model in Claude Code, that is, the model ID assigned to the `fable`, `opus`, `sonnet` or `haiku` alias. The value is a comma-separated list of the capabilities that the pinned model supports, such as `effort,thinking`. The shell example below uses a placeholder model ID.

```bash
export ANTHROPIC_DEFAULT_OPUS_MODEL="your-opus-model-id"
export ANTHROPIC_DEFAULT_OPUS_MODEL_SUPPORTED_CAPABILITIES="effort,thinking"
claude
```